**Q: I'm new to this. If I want Claude to write a story about someone finding a hidden talent, what would a list of requirements actually look like?**

Keep your original request and add the qualities the story should have. These are called output quality guidelines. For example:

```
Write a short story about a character who discovers a hidden talent.

Guidelines:
1. Keep the story under 1,000 words
2. Include a clear action that reveals the character's talent
3. Feature at least one supporting character
```

The first line sets the length, and the other two name elements the story must contain. Without them, Claude could write 200 words or 2,000, with one character or five. Each guideline describes the finished story rather than how to write it.